**Decision guide: which rule of the Zoom plugin's Unreal pattern applies**

The Zoom plugin is a partner-built Claude plugin in the anthropics/knowledge-work-plugins repository. Its Meeting SDK skill holds an Unreal join/start pattern, which covers joining or starting a meeting through the SDK's wrapper from Blueprint nodes or C++. Several of its rules depend on the situation a developer is in.

**Is the wrapper method one that has been modified?** If so, the native documentation is checked against it: the pattern says to verify the input and output differences between the modified wrapper method and the native docs.

**Do the Blueprint nodes diverge?** In that case the recommendation is a thin C++ adapter, kept for validation logic that is shared.

**Has a wrapper mode been selected, and is a particular node or function planned?** The developer confirms that the node or function is present in that mode. This rule, along with the two above, makes up the pattern's Blueprint/C++ guardrails.

**Is the project about to offer meeting controls that a user can operate?** Wrapper event callbacks should already be bound by then. Binding them is the fourth and final step of the join/start sequence, and the pattern places it before user-interactive meeting controls.

**Is the project ready to trigger join or start?** Two steps come earlier. The wrapper SDK context is initialized, and then authentication is done with a short-lived token or signature that a backend has provided.